A Claude skill, meaning a set of written instructions that Claude opens when a job matches it, is rarely right the first time. Improving one follows a short loop. Run the skill, judge the output yourself and improve it, then show Claude your better version. Finish by asking Claude what it would change in the skill's instructions so that it does better next time.